`RevealAccountComplianceReviewItem` is the only Safety Cases IAM action on Claude Platform on AWS that authorizes reading the prompts and responses of flagged messages. The Safety Cases API is what a team uses to review messages flagged by automated safety monitoring. A different action, `RespondToAccountComplianceReviewCase`, authorizes responding to a Safety Case, and a response closes that case.